**Q: As I read it, the novelty check in the claude-for-legal invention-intake skill doesn't actually search prior art, it just looks at what the inventor wrote. Have I got that right?**

You have. Screen 1 of `/ip-legal:invention-intake`, called novelty signals, asks whether the disclosure describes something new, and it examines only the disclosure's own description for self-evident novelty problems. The skill says plainly that this is not a full novelty analysis, because that requires a prior-art search, which is a separate step the skill does not perform. When the description is ambiguous on novelty, Claude is told to mark it 🟡 (flagged for a further look) and leave it for the prior-art search to settle.